**Some tool calls in my Claude Managed Agents session go straight through and others hang until my Java client replies. What decides that?**

A call pauses for your decision in two circumstances: under `always_ask`, or under `auto` when no determination was made for it. So `auto` does not guarantee that your client is never consulted. You can spot a paused call from the tool-use event itself, because its evaluated permission is `BetaManagedAgentsAgentEvaluatedPermission.ASK`:

```java
var ask = Optional.of(BetaManagedAgentsAgentEvaluatedPermission.ASK);
var call = event.asAgentToolUse();
boolean paused = call.evaluatedPermission().equals(ask);
```

When `paused` is true, send a `BetaManagedAgentsUserToolConfirmationEventParams` event carrying `call.id()` and a result of `ALLOW` or `DENY`. The same check applies to MCP calls, which you read with `event.asAgentMcpToolUse()`.